Years ago Priya built a website for her translation business somewhere else, and she has since started using tinydot. She would like the older material brought over and does not want to retype it page by page.

The Tinydot plugin for Claude, found in the Claude marketplace, has a slash command for this purpose. The `/import` command imports an external website into a tinydot site. Priya's old business site is external, since it lives outside tinydot, and that makes `/import` the command that matches her goal. It differs from `/draft`, which creates a new page in a tinydot site, and from `/edit`, which edits a page that is already there. Once her material is in a tinydot site, the plugin's `/review` command can review the content for issues and improvements.